**Leadership keeps asking what we're getting out of Claude, not just how many people log in. Does the dashboard show how people work with it and what comes out?**

Two sections of the Overview page in Claude Team and Enterprise usage analytics answer this. "How are they using Claude?" reports adoption level, product stickiness, skills (with cost per use and number of uses), connectors (with the number of users plus counts of read and write actions), and "How agentic is their work?", which is in beta. "What are the results?" covers output: PRs created, designs created, file operations, conversations, MCP writes and estimated time saved. For a leadership update on value, the results section is the place to start.